Metadata about end customers, separate from any prompts or Claude outputs, stays with Anthropic under standard retention policy until the developer deletes the profile holding it. The Claude API feature for this data is user profiles, at `/v1/user_profiles`. Zero data retention does not cover it, in Legacy or EFS (Enterprise Frontier Safeguards, beta) form. It is not a HIPAA-eligible service either, so a HIPAA-enabled organization may call it only with profile data free of protected health information.